**Required variables for the Anthropic-managed Google Cloud provider**

To make Claude Code send model requests to Claude Models on Google Cloud (Anthropic managed), one switch is always needed, and its value is `1`; the variable is `CLAUDE_CODE_USE_ANTHROPIC_GOOGLE_CLOUD`. The workspace ID is conditionally mandatory. If you supply your own base URL through `ANTHROPIC_GOOGLE_CLOUD_BASE_URL`, you may leave it out, and in every other case you must provide it in `ANTHROPIC_GOOGLE_CLOUD_WORKSPACE_ID`.